**Who picks the account when the session and the Claude identity disagree?**

*We treat logged-in visitors as logged out during connector sign-up. If Dana's session is active but the person signs in with Claude as Lee, does Claude decide which account connects?*

No, your server decides which account to use. Once it has chosen, log the person in to that account and name it on your permission screen, the page where they allow Claude access.

One restriction applies: don't store the `sub`, the identifier you use to look up the account of the person who signed in, on the account that the browser was already logged in to. In your example, Lee's `sub` must not be written to Dana's account. Signing in with Claude is in beta, so behavior can change.